Models API queries give an application programmatic access to the limits and capabilities of Claude Fable 5.2 (`claude-fable-5-2`). The model's published specifications include a 1M-token context window, a maximum output of 128K tokens, and text and image input with text output. When software, not a person, needs to know what the model's limits and capabilities are, the Models API is the feature to call.